A freelancer maintaining a climbing gym's booking site is asked to accept Claude accounts at login. He assumes a proprietary handshake and starts sketching custom logic for learning who the climber is.

Signing in with Claude, a Beta Service on Claude Platform, follows a known standard instead. It runs on Claude Platform OAuth and uses OpenID Connect (OIDC). Anthropic plays the role of OpenID provider. Every sign-in is an authorization code flow protected with Proof Key for Code Exchange (PKCE): the site sends the climber to Claude, gets a code back, and exchanges that code.

The result is a signed ID token holding the details that the climber approved. He can plan the work as an OIDC integration with PKCE, keeping in mind that endpoints, parameters, and behavior can change during the beta.